The value `2026-10-21` appears in the example call that fetches a spend limit increase request from the Claude API. It is sent as a request header, written in curl like this:

```bash
-H 'anthropic-version: 2026-10-21'
```

The header's name is `anthropic-version`. On the beta Get Spend Limit Increase Request endpoint, which lives at `GET /v1/organizations/spend_limit_increase_requests/{spend_limit_increase_request_id}`, it takes a string and is marked optional.